If a deal's settings disagree with the house approach, the deal's settings win in Anthropic's corporate-legal plugin. Its skills consult both the plugin config for house positions and a separate file for the current transaction, and they give priority to the latter on conflicts. That file is written by the `--new-deal` option of the cold-start-interview skill in the claude-for-legal repository, in a folder named after the deal's code name:

```
~/.claude/plugins/config/claude-for-legal/corporate-legal/deals/[code-name]/deal-context.md
```